**Two strings keep appearing in text editor tool examples for Claude: `text_editor_20250728` and `str_replace_based_edit_tool`. Which goes where?**

They fill separate fields of the same tool entry in a Messages API request. `text_editor_20250728` identifies the version of the tool and belongs in `type`. `str_replace_based_edit_tool` is what the tool is called and belongs in `name`:

```json
{
  "type": "text_editor_20250728",
  "name": "str_replace_based_edit_tool"
}
```

The name comes back to you as well. When Claude asks to view or edit a file, the `tool_use` content block in the response has `"name": "str_replace_based_edit_tool"`, with the command and path inside `input`. The version matters for options: `max_characters` needs `text_editor_20250728` or later.